**Q: In the Python Claude Agent SDK every `UserMessage` seems to have a `uuid`, so I save them all as restore points for file checkpointing. Any problem with that?**

Yes: some of those UUIDs aren't checkpoints. A checkpoint belongs to a prompt your app sends to start a turn. User messages carrying tool results also have a UUID, but it isn't a restore point. With `enable_file_checkpointing=True` and `extra_args={"replay-user-messages": None}` in your options, filter inside the `receive_response()` loop by requiring that both `tool_use_result` and `parent_tool_use_id` are `None`:

```python
if (
    isinstance(message, UserMessage)
    and message.uuid
    and message.tool_use_result is None
    and message.parent_tool_use_id is None
):
    safe_checkpoint = message.uuid
```

The UUIDs that pass this test are the ones to give `rewind_files()`.